A wholesale coffee roaster wants to know how much of his sales depend on his biggest café accounts. If one café were listed twice, his dependence on it would look worse than it is.

Anthropic's Small Business plugin flags this trap in its growth-pulse skill as double-counting inside one source. The sales-by-customer summary returns both a parent summary row and a separate total row for the same customer. Claude is told to filter out rows marked as totals before ranking customers or computing concentration, the share of sales that comes from the top customers. Without that filter, the same customer lands in the list twice and the concentration figure comes out too high.